**Diagnose first, then decide whether to ask for a new link**

A fresh link from the same customer organization repairs just one of four problems that stop the Claude API from billing that customer: the one caused by turning off operator-only authentication. It does nothing for a wrong credential on your request, for the state of the customer's organization, or for a cause visible only to Anthropic. In Claude Platform OAuth linked billing (beta), check the credential first, then the authentication setting, then the organization, and escalate last. All four surface as `403 user_profile_not_billable`.